**Steering delegation without orchestration code**

A coordinator in Claude Managed Agents (beta) receives delegation tools automatically and decides when to use them, so the developer shapes those decisions in prose. For a research lead, four instructions do the work: send independent, reading-heavy questions to the worker by name, make each spawn one self-contained task, run several in parallel, and start a workflow run when a few spawns cannot cover all the questions. They go in the lead's `system` prompt, as in this Python SDK call, which omits `tools` and `multiagent`.

```python
lead = client.beta.agents.create(
    name="Research lead",
    model="claude-opus-5-6",
    system="Give every independent, reading-heavy question to Web researcher. Use one self-contained task per spawn and run several in parallel. If a few spawns cannot cover the questions, start a workflow run that hands each one to Web researcher.",
)
```